**Install name conflicts with `mcp-tunnel` on Docker Compose**

`mcp-tunnel` is the deployment directory name used when adding a Docker Compose host to a Claude Enterprise MCP tunnel:

```bash
mkdir -p mcp-tunnel/config && cd mcp-tunnel
```

If the host already runs a tunnel stack from a directory named `mcp-tunnel`, the added install must use another install name. Using the same name replaces the existing stack's containers and can overwrite its files.